`audit-sequence` is a component of the Oak National Academy plugin for Claude. It checks a draft plan against two things: Oak's thread-graph of coherently sequenced units, and the prior knowledge statements that each of those units records. According to its description in the Claude marketplace, it is meant to be used when someone asks to audit, sanity-check or sequence-check a plan.